The roughly 11% figure associated with output-token cuts in Claude apps is a practitioner report. One customer self-reported reducing output tokens by about that much, with quality flat or up. The number did not come from a benchmark measurement, so it carries the weight of a single customer's account. A developer who wants to know what output-token prompting achieves in a given app should measure it on that app's eval.